Before a company's practices can be compared with an AI law, the law's demands have to be itemized. Each substantive requirement gets its own numbered row, with the requirement itself, a citation to where it appears, and a category beside it. The text being read may be the regulation, guidance, or a summary. This extraction is Step 2 of the workflow in `reg-gap-analysis`, a skill that directs Claude and belongs to the AI Governance plugin in the claude-for-legal repository published by Anthropic.